Output from a shell command does not stay inside your sandbox merely because you host Claude Managed Agents yourself. Once that output is a tool result, it is part of the conversation, as are prompts and tool inputs. In self-hosted Claude Managed Agents, the conversation so far goes to the inference provider, the service answering the server's requests to the model, with every model call.